# Issuers with a path in split metadata

Split metadata is one of two methods that let Claude Enterprise complete OAuth sign-in through an MCP tunnel. Once the authorization server has a tunnel route, two documents are edited so that Claude is directed to the route's tunnel hostname: the authorization server's metadata and the MCP server's `/.well-known/oauth-protected-resource`. The first is normally `/.well-known/oauth-authorization-server`, and `/.well-known/openid-configuration` is edited only when the server publishes nothing else.

Some issuers end in a path. For a new `issuer` of `https://auth.abc123.tunnel.anthropic.com/realms/example`, the document to edit is `/.well-known/oauth-authorization-server/realms/example`. The MCP server's document repeats the issuer exactly, path included:

```json
{
  "resource": "https://docs.abc123.tunnel.anthropic.com/mcp",
  "authorization_servers": ["https://auth.abc123.tunnel.anthropic.com/realms/example"]
}
```

The new value reaches two further places. The first is the token. If the authorization server includes `issuer` in its tokens, the MCP server must be set up to accept both the former and the new issuer, and every other application that validates `issuer` needs a check. The second is the redirect after sign-in. Any `iss` value in it, as defined by RFC 9207, must match the new `issuer` exactly, or Claude refuses the sign-in. For a server that adds its own issuer to the redirect, as Keycloak does, the other method, the **Tunnel OAuth configuration** connector setting, is the one to use.

Moving the issuer doesn't move every endpoint. A revocation or userinfo endpoint goes on the tunnel hostname, because Claude is its caller. The MCP server is the caller for `jwks_uri` and any introspection endpoint, so those remain on a hostname that it can reach.